**Test setup: reading several failed checks at once**

**Test setup**, the Claude Console test of a bucket for Enterprise Frontier Safeguards (EFS, in beta), can show multiple failed checks together. The first message begins "Anthropic could not assume the verify role", and the others say that a role "must have the setup template's trust policy". This can happen even when the bucket and roles were created exactly as described. Begin by looking at your IAM role names. A message that Anthropic couldn't run the test is a separate case: try again in a few minutes, and tell your Anthropic account team if it persists.